**The pass threshold for Claude Code evals**

The pass threshold decides whether a CI run of a Claude Code eval suite succeeds. In the example workflow from Claude Academy's AI-native SDLC playbook, the threshold is every eval passing. The script counts failed evals in the variable `failed` and finishes with these lines:

```bash
echo "$failed eval(s) failed"
[ "$failed" -eq 0 ]
```

That level is not mandatory. A suite of 20 to 50 evals may set a lower threshold.